The Zoom OAuth scope `phone:read`, a permission described as "View your phone information", covers seven APIs for a user's call data. According to the Classic OAuth Scopes reference in the partner-built Zoom plugin (part of Anthropic's knowledge-work-plugins repository), they are Get user's call logs, Sync user's call logs, Sync user's call history, Get call history detail, Get call log details, Get call element and Get User AI Call Summary Detail.